**eSentire Atlas and the Claude Compliance API**

eSentire Atlas integrates with Anthropic's Claude Compliance API to deliver 24/7 managed detection and response for Claude usage. eSentire ingests activity events and conversation content, then correlates them with endpoint, identity, and cloud telemetry. It also investigates and responds to threats and policy violations on its customers' behalf. The Compliance API serves Claude Enterprise plans and Claude Platform customers, with one limit: conversation content is provided for Claude Enterprise, while Claude Platform provides activity feed events and no prompts or model responses.